**Troubleshooting: Claude still breaks "DO NOT" rules in a long prompt**

*Symptom.* An application asks Claude to write technical articles. Early drafts mentioned that the author was an AI, overused emojis or had a cringey tone, so prohibitions were added one at a time. The prompt now holds a long list of "DO NOT" instructions, yet some articles still contain emojis, a reference to being an AI, or unprofessional wording.

*Diagnosis.* Piling more constraints into one prompt does not guarantee that all of them are obeyed. However long the list becomes, Claude can sometimes violate items on it.

*Fix.* Replace the single request with a two-step chain, that is, two requests to Claude made in sequence.

1. Send the original prompt with all of its constraints still in place, and accept that the article that comes back will be imperfect.
2. Send a second request containing that article and asking Claude to revise it according to specific, focused instructions.

The instructions for the second request can read as follows, with the draft article placed beneath them:

```text
Revise the article provided below. Follow these steps to rewrite the article: 1. Identify any location where the text identifies the author as an AI and remove them 2. Find and remove all emojis 3. Locate any cringey writing and replace it with text that would be written by a technical writer
```

*Trade-off.* A second request can look like added work. Chaining often gives more reliable results than forcing every requirement into one complex prompt, though "often" is not the same as "always."